Replacing a built-in header on Claude Code's `/v1/models` discovery call takes a custom header that has the same name, in any letter case, and a value that isn't empty. Headers with other names are simply added to the request. Developers using company sign-in can't override the credential headers this way, since custom `Authorization` and `x-api-key` entries are discarded. The variable that holds these headers is `ANTHROPIC_CUSTOM_HEADERS`.